**Q: My tool runner resumed a stopped turn on a message thread and executed tool calls I never saw in the message it yielded. I even hit `break`. How do I control this?**

On a message thread (beta) in the Anthropic Python SDK, a tool runner that resumes a turn also runs that turn's earlier tool calls. Those calls aren't in the message it yields, and they run even after a `break`. The exception is calls that were in the `deferred_tool_calls` of an earlier runner on the same thread when you left that runner's loop early.

To decide which calls run, don't resume with the runner. Finish the turn with `send()`, which resumes when called with no messages, then find the turn's calls in `thread.messages` and answer them yourself.